A consulting firm's report generator runs on Claude Opus 5.6, a model aimed at long-running agentic coding and knowledge work. The developer is looking for the main way to influence how much the model reasons and what each report costs.

Adaptive thinking is always on for Claude Opus 5.6, so the effort parameter is that main control. The model accepts all five levels: `low`, `medium`, `high`, `xhigh` and `max`. She should begin at `medium`, the default, and state it explicitly, as in this Python SDK call:

```python
response = client.messages.create(
    model="claude-opus-5-6",
    max_tokens=4096,
    messages=[{"role": "user", "content": "Outline a market entry report"}],
    output_config={"effort": "medium"},
)
```

Next she tries other levels on the firm's real tasks. Where quality holds at `low`, she uses `low`. Where a higher level improves reports enough to justify the cost, she moves up.